Claude Sonnet 5 defaults to `high` effort on the Claude API and Claude Code. Effort controls how many tokens a response spends, and `high` suits complex reasoning, coding and agentic tasks where quality outweighs speed or cost. `xhigh` is for the hardest coding and agentic tasks. `medium` is a cost-saving step-down, comparable to Claude Sonnet 4.6 at high effort. `low` fits high-volume or latency-sensitive workloads, including chat and non-coding uses. `max` gives the highest capability with no constraints on token spending.